The **In review** status locks a Linked billing app (Claude Platform OAuth, beta) to proven domains, the ones your organization has shown it controls with a DNS TXT record. The homepage and each redirect URI that isn't local must already be on them, or the Claude Console refuses the change without offering a way to prove a domain. Wait for the review to end before moving. An app in testing faces this check only at publishing.